A site reliability engineer gets paged with "tool failed" and nothing more. She wants alerts that separate a bug in the team's own code from a usage limit or an expired login.

On Claude's OpenTelemetry tool spans, `error.type` describes a failed tool use. It is `tool_error` when the tool's code raises an error or the tool returns an error result. Spans emitted by the Claude API use more specific values in these cases:

- **Messages API server tool:** an error result gives its `error_code` instead, for example `max_uses_exceeded`.
- **Managed Agents, failed MCP server connection:** `mcp_authentication_failed_error` when authentication failed, and `mcp_connection_failed_error` otherwise.
- **Request failed during the tool use:** the request's error type.

She can write one alert rule per value, for example sending `mcp_authentication_failed_error` to whoever manages the MCP server's credentials.